**What `vN/change.patch` contains**

`vN/change.patch`, where `vN/` is the directory for round N, stores the diff that the round made. The `/claude-api hillclimb` loop, which iterates on a Claude-powered app against a fixed eval, edits the actual files in the user's codebase, so this patch both documents the change and makes a clean revert possible. A brand-new artifact has no earlier version to compare with, and in that case the diff is taken against `/dev/null`.